AutoRFP.ai's connector for Claude lets users draft with content that their team has already written and approved, according to its marketplace listing. The listing names three situations: answering a security questionnaire, building a proposal section, and replying to a due diligence questionnaire. In each, it says, Claude works from the team's reviewed answers for an "accuracy-first response." Use of the connector requires an AutoRFP.ai account.